A create request with a valid URL and valid event types can still be rejected because of how the organization stands. If 32 organization webhook endpoints already exist, one more would pass the cap. If the organization lacks a default workspace, the request is refused as well. The organization webhooks API, in beta on the Claude API and reached through the Admin API, reports both conditions with a `400`, the same status it uses for invalid input.